**Briefing: What the Export Fills In and What the User Supplies**

The TRES Finance plugin for Claude Code includes `tres-export-3rd-party-contacts`, a skill that helps build a TRES address book from counterparty addresses that have not been named yet. The work is split between Claude, following the skill, and the user.

**Claude's share.** The skill has Claude write every address into the Contact Address column of the "Contacts" tab with its original casing. Rows run from highest to lowest total fiat volume, the same order used on the second tab, "Address details". The figures on that second tab have three origins. Inflow and outflow transaction counts, along with inflow and outflow USD values, are taken from the results of the `accountTxsSummary` GraphQL query. Total USD is calculated by adding the inflow and outflow fiat values. Network is inferred from the format of each address. The finished XLSX is saved to the outputs directory with a descriptive filename like `tres_3rd_party_contacts_<org_name>_<date>.xlsx`, where underscores replace spaces and special characters.

**The user's share.** Contact Name and Contact Tag are left blank in the exported "Contacts" tab. The user types a Contact Name for each recognized address. A Contact Tag is optional, and the skill offers `Exchange`, `Vendor` and `Treasury` as examples.

**The handoff.** When labeling is done, the user uploads the "Contacts" sheet back into TRES with the contacts import skill.